Suppose a Claude API prompt mixes fixed instructions with details that differ on each request. The fixed instructions belong at the start and the changing details belong after them, because that is the order prompt caching benefits from: the cache works on the prompt's prefix. The rearranged prompt is a different prompt, which means it needs a run through the application's eval to confirm that results hold up.